**Q: This is my first time drafting a trial protocol with Anthropic's clinical-trial-protocol skill. All the sections are written now. What am I supposed to do next, and in what order?**

The example summary for Step 4 of the skill, which ships in Anthropic's healthcare plugin, lists five next steps in this order:

1. Proceed to Step 5 to concatenate all sections into the final protocol.
2. Review the complete protocol after Step 5.
3. Validate the sample size calculation with a biostatistician.
4. Submit to FDA for a Pre-Submission meeting, if applicable.
5. Submit to the IRB (Institutional Review Board) for approval.

Only the FDA Pre-Submission step is marked as conditional, and IRB submission comes last.